**No spare pocket for extras in a repair ticket**

Mechanics at a bicycle shop jot free-form notes, and the owner's app has Claude convert them to tickets. To catch surprises such as a cracked saddle, the developer left the schema open so that any extra text field could be added.

Structured outputs in the Claude API, which hold a response or a tool input to a JSON schema, don't allow open objects. Every object must set `additionalProperties: false`, and any other value, whether `true` or a schema for extra fields, is unsupported. Surprises need a declared field:

```json
{
  "type": "object",
  "properties": {
    "bike": {
      "type": "object",
      "properties": {"brand": {"type": "string"}},
      "required": ["brand"],
      "additionalProperties": false
    },
    "other_findings": {"type": "array", "items": {"type": "string"}}
  },
  "required": ["bike"],
  "additionalProperties": false
}
```

The setting appears twice because the rule covers the inner `bike` object as well as the outer one.